**Secrets held by the self-hosted Agent Proxy**

Claude Code's self-hosted Agent Proxy has the Agent Proxy key, which identifies it to Anthropic, and any secrets you keep on its machine. It also has the key of its interception certificate authority (CA), which lets it decrypt sessions' requests; sessions get only that CA's certificate. The proxy additionally sees the secret that a runner, the pod, VM, or container taking a session, starts with.